The owner of a dog-grooming chain bookmarked a progress page on Monday. Its developer, tuning the booking assistant, has since emailed three newer files, and the owner keeps opening the stale one and scrolling past very long diffs.

A custom page in Claude's eval and hillclimb workflow, one written in addition to the builder's `report.html`, stays a single file for the whole run. Its script rebuilds it in place each time a step or round finishes, rather than producing a new file per step, so the same filename always holds the latest state.

Two display rules go with that. Anything long is collapsed by default, so the diffs open on demand. A round that is still running is labelled in the form `N/M cases`, for example `18/40 cases`, which separates it from the rounds that are complete.